**Trace table: four truncated responses in a PHP tool runner**

This trace follows the beta tool runner in the Claude PHP SDK through a worst case, where every response is cut off by the output limit. The runner is a helper that repeats Messages API requests and runs tools until Claude stops calling them.

```php
use Anthropic\Beta\Messages\BetaStopReason;

$runner = $client->beta->messages->toolRunner(
    maxTokens: 1024,
    messages: [['role' => 'user', 'content' => 'Describe the weather in every state capital.']],
    model: Model::CLAUDE_OPUS_5_6,
    tools: [$getWeather],
    maxIterations: 10,
);

$maxTokenCeiling = 8192;

foreach ($runner as $message) {
    if ($message->stopReason === BetaStopReason::MAX_TOKENS->value) {
        $current = $runner->getParams()['maxTokens'];
        if ($current >= $maxTokenCeiling) {
            break;
        }
        $doubled = min($current * 2, $maxTokenCeiling);
        $runner->setMessagesParams(['maxTokens' => $doubled]);
    }
}
```

| Iteration | `$current` | Branch taken | Next budget |
|---|---|---|---|
| 1 | 1024 | setter called | 2048 |
| 2 | 2048 | setter called | 4096 |
| 3 | 4096 | setter called | 8192 |
| 4 | 8192 | `break` | none |

In iterations 1 to 3 the history does not grow. Calling `setMessagesParams()` inside the loop cancels the runner's automatic append of that turn, so the truncated message is dropped and the next iteration retries with more room. The other setter, `pushMessages()`, cancels the append in the same way, and in both cases the conversation proceeds from the state the code supplied. `getParams()` is the reader, which is how each iteration learns the budget it just used.

Iteration 4 meets the example ceiling of 8192 and accepts the truncated response.

Casing matters throughout the listing. The array key `'maxTokens'`, both when read and when written, matches the camelCase named parameter passed to `toolRunner()`. The comparison also uses `->value` on the enum case.